**Q: How can a Claude API request hit its token limit when the answer I asked for is one sentence?**

Check whether thinking is on. In that case `max_tokens`, the limit that the API enforces on one response, covers thinking and tool calls as well as text. A cap sized for a single sentence can be used up while the model is still thinking, and the request then ends before any answer is written. The model can't see this limit, so it has no way to pace itself against it. Set `max_tokens` above what healthy requests need once thinking and tool calls are counted, and treat it as a backstop instead of a way to control reply length or speed.